**My switch statement on stop reasons was written for Claude Sonnet 5. Any new case to add for schema-constrained calls on Claude Sonnet 5.6?**

Add `schema_enforcement_failed`. With structured outputs or strict tool use, a Claude Sonnet 5.6 response that fails to match your schema can end with that stop reason. Such mismatches are rare. When one happens, throw the response away and retry, with a cap on the number of attempts. Your existing code has never met the value, because Claude Sonnet 5 doesn't return it, and neither do the other earlier Sonnet and Haiku models that you might migrate from. The platform matters too: Amazon Bedrock returns an error in place of this stop reason.